**Typing fails in the middle of `left_click`, `type`, `key`**

The click succeeded, so its result is an ordinary acknowledgment. The `type` call failed, so its `tool_result` describes the problem in text and is flagged as an error. The `key` call is left unexecuted, yet it's still answered as an error with fixed wording:

```json
{
  "type": "tool_result",
  "tool_use_id": "toolu_01FkP8rTz6uYh2mNq4LsXw7v",
  "toolset_name": "browser",
  "is_error": true,
  "content": "Not executed: an earlier action in this turn failed."
}
```

Claude's browser use tool calls this treatment of later blocks the halt rule.